**Q: Does trusting another org give my sandbox an exception for firing their Claude Code routine?**

No exception exists for that case. In Claude Managed Agents (beta, header `managed-agents-2026-04-01`), when code in a `limited` cloud sandbox sends a request that triggers a Claude Code routine, the routine's token counts as the key. If that token comes from an organization other than the session's, the request returns 403, even if you trust the organization. The error reaches sandboxes in stages from December 14, 2026. A trigger request with another organization's token may go through today, but it's a listed call, so move it out of the sandbox while it still works.